# Troubleshooting: Claude Code auto mode messages behind an LLM gateway

Claude Code's auto mode uses server-side checks on the actions Claude attempts. When traffic passes through an LLM gateway, the message a developer sees points the operator toward a particular cause.

**`this session isn't eligible` or `Auto mode can't check actions in this session`.** Start by establishing whether the server-side checks are reaching the developer's sessions at all. The **Auto mode server** row in `/status` reports this.

**`Auto mode couldn't check this action`.** Look at the `tool_use` IDs before anything else. Compare a logged response on both sides of the gateway and see whether the gateway changes them; they have to pass through with the same values.

**`Request too large`, or another size error.** A request that carries the `safeguards` field for the checks can be up to about 1 MB bigger than one without it. Review the gateway's request size limits.

**`auto mode's check had no usable answer` or `gave no verdict`, while the row reads `Enabled` both before the first prompt and after the reply.** The first suspects are timeouts and buffering that end responses early. The next is any component that rewrites the response body. The cause can also lie outside the gateway, for example in a hook.

**`not offered here` in the row's value.** The checks are unavailable to this session, and support is the place to go.

**`not offered for this model` in the row's value.** The session is running an older Amazon Bedrock model. Change to a model or inference profile supported by auto mode.